The Campfire integration for Claude works with a user's Campfire ERP (enterprise resource planning system). According to its Claude marketplace listing, users can ask questions about projects, contacts, and financials in natural language. The listing also says that they can create board decks, generate insights from their data, and make informed decisions "as a native part of your AI workflow."